**I'm writing an MCP client and a tool marks some parameters to be copied into HTTP headers. How do I turn numbers and booleans into header text?**

In the Model Context Protocol's Streamable HTTP transport (protocol version 2026-07-28), a parameter annotated with `x-mcp-header` is mirrored into an `Mcp-Param-{Name}` header. The client MUST encode the value first, which keeps transmission safe and prevents injection attacks. The first step converts the value by type:

- `string`: unchanged
- `integer`: decimal text, such as `42` or `-7`
- `boolean`: lowercase `true` or `false`

Those three are the only types the annotation may be applied to; `number` is not permitted. After conversion, check whether the text is safe as a plain ASCII header value. If it isn't, wrap its Base64 form as `=?base64?{Base64EncodedValue}?=`.